**Q: I turned on prompt caching with Opus 5.6 expecting savings, yet the first request was priced above normal input. Bug?**

A: That's expected. On Claude Opus 5.6, putting tokens into the prompt cache costs more than sending them as regular input, and the savings come from reading them back. Per million tokens (MTok), base input is $4, a 5-minute cache write is $5, a 1-hour cache write is $8, and a cache read is $0.20. Take a 100,000-token prompt: it costs $0.40 as plain input, $0.50 or $0.80 to write depending on the duration, and $0.02 per read. The $0.20 read price is specific to Claude Opus 5.6, because cache read rates vary by model.